To save time, a student developer named Wei plans to build his hackathon meeting page with no server at all, pasting his app credentials straight into the browser code.

The zoom-meeting-sdk-web skill in the partner-built Zoom plugin rules this out. Both options of the Zoom Meeting SDK for Web, the full-page Client View and the embeddable Component View, require a JWT signature from a backend server. The skill's warning is direct: "Never expose your SDK Secret in frontend code!"

The SDK Secret therefore stays on the server, and the browser asks for a signature:

```javascript
const sigRes = await fetch('/api/signature', {
  method: 'POST',
  headers: { 'Content-Type': 'application/json' },
  body: JSON.stringify({ meetingNumber, role: 0 }),
});
const { signature, sdkKey } = await sigRes.json();
```

Wei passes the returned `signature` to the join call. Switching views would not remove the requirement.